**Q: I use Claude outside the United States and English isn't my first language. I thought crisis lines like 988 were an American thing. Is there anything for me?**

There very likely is. The 988 Suicide & Crisis Lifeline serves people in the United States, but crisis helplines exist in countries around the globe, and many offer support in local languages. A crisis helpline is a free service where a trained person supports you, often by phone, text, or online chat.

To locate services in your region, go to claude.findahelpline.com, a worldwide directory maintained by ThroughLine. You can visit it any time, whether or not Claude is showing you a crisis support banner. Not every helpline offers every language, so check the ones listed for your area.